If you want a command of your own to produce the API credential that Claude Code uses, there is a settings key built for it. That key is `apiKeyHelper`. All four settings locations accept it, so it can be set at the user, project or local level, or placed in organization-managed settings.